Task 2 (Financial Modeling) of Anthropic's initiating-coverage skill requires access to company financial data before it starts. For a public company, that means the latest 10-K and recent 10-Qs from SEC EDGAR. For a private company, it means financial statements or estimates from available sources. The user may instead supply pre-extracted historicals, which should be clean and contain 3-5 years of income statement, cash flow and balance sheet data. Task 1 company research is optional context. When input verification fails, the skill tells Claude to stop and obtain financial statements (10-K or equivalent) before proceeding.